# Scenario: starting EFS on Claude Platform on AWS with a Legacy ZDR arrangement

An organization on Claude Platform on AWS has a Legacy Zero Data Retention (ZDR) arrangement. Its Amazon S3 bucket has passed **Test setup** in the Claude Console, and the admin wants Enterprise Frontier Safeguards (EFS, in beta) to store Sealed Safety Data there through customer-owned storage.

**First, the organization check.** Selecting a bucket for a workspace ties it to the Anthropic organization the admin is signed in to, and that tie should be treated as permanent. She confirms that this organization's workspaces are the ones that will use the bucket.

**Next, the workspace.** The usual Console procedure edits an existing workspace: open its **Data retention** page, select the **Enterprise Frontier Safeguards** card, choose the bucket under **Sealed Safety Data storage**, and save. With Legacy ZDR on Claude Platform on AWS, she uses a new workspace and selects the card and the bucket while creating it. The Admin API behaves differently. Attaching a bucket there moves a Legacy ZDR workspace to EFS, and if the failure `message` says the workspace can't move to your own storage, the remedy is to create a workspace with the bucket already attached.

**Then, the second storage setting.** Claude Platform on AWS also calls for the bucket under **Safety Case and Transcript storage**. On Claude Platform, that setting is optional and accepts the bucket only if it can receive Transcripts and Safety Cases. Left empty there, it means Safety Cases reach the team only with access to the Safety Cases API.

**A key decision.** Anthropic strongly recommends a customer-managed key for the workspace, beyond the bucket's own KMS key, but does not require one.

**Timing.** The selection doesn't take effect right away, so she makes it before the workspace carries traffic that needs to be stored in the bucket.